**Our Claude stream parser has run for months without a surprise. Can I call the event handling finished?** *It covers every event name that has ever appeared in our logs, and I'd like to close the ticket.*

Close it once the parser also copes with names it has never seen. Anthropic's versioning policy allows new event types to be added to Messages API streams, so your logs describe only what has arrived so far. Code that consumes the stream should handle unknown event types gracefully.

A quick test is to feed the parser a recorded stream with one made-up event name inserted between two `content_block_delta` events. If it crashes or abandons the response, add a fallback path for unrecognized types so that it carries on with the events it does know.